**Is there an API call that tells me who is in my organization? I'd like to stop keeping a spreadsheet by hand.**

Yes. The Claude API has a List Users endpoint that lists the members of an organization. It is a `GET` request to `/v1/organizations/users`, so the full URL is `https://api.anthropic.com/v1/organizations/users`.

The members come back in an array called `data`. Every entry gives the person's ID, name, email, organization role and the time they joined. Results are paginated, with 20 members per page by default, so a larger organization needs either a higher `limit` (up to `1000`) or several requests. You can also narrow the list by email address or by role with query parameters.